When an integration written against the Claude API's initial release, `2023-01-01`, is brought up to date, two response values it may have relied on are gone. They were legacy values named `truncated` and `exception`. Their removal dates to the next entry in the version history, `2023-06-01`, a version selected like any other through the `anthropic-version` request header.